A freelance developer, Callum, is about to hand a Zoom chat bot over to a landscaping firm. The address that receives Zoom's events is still plain HTTP, and the code that checks incoming requests was switched off during testing. He wonders whether either shortcut can stay at launch.

Neither can, according to the security best practices in the `build-zoom-team-chat-app` skill, part of the Zoom plugin in Anthropic's `knowledge-work-plugins` repository. Two of its rules for Zoom Team Chat integrations concern webhooks, the requests Zoom sends to a bot's endpoint when events occur. The first is to always validate webhook signatures using the `x-zm-signature` header. The second is to use HTTPS, which the skill says is required for production webhooks.

Callum turns signature validation back on for every request and moves the endpoint to HTTPS. The skill's `concepts/security.md` is its fuller security reference.